A front-end designer is sketching product cards for a bookstore's shopping assistant. His first plan has the model write the price and the return terms directly into each card. A colleague questions where those values should come from.

The commerce-architecture skill of the commerce-builder plugin, part of Anthropic's anthropics/commerce-agents repository, rules the plan out. Its "Do not" list says not to let the model author a price, a figure, or a term. In the reference design, components are joined from server records, and the commerce-ui-tools skill covers how that works.

For the designer, this means the price and terms on a card come from the server's records and not from text the model generated. The rule names figures as well as prices and terms, so a number displayed in a merchant agent's component is treated the same way.